An engineer maintaining a code review bot on Amazon Bedrock edits his Terraform provider settings, then tries to tear down a test resource. The run ends with `Cannot tell whether the resource exists`, and he wonders if Terraform has dropped its record of the resource.

It hasn't. For Claude Managed Agents on Amazon Bedrock (`platform = "bedrock"`), the Anthropic Terraform provider gives this error on a run that reads or deletes a resource in two situations:

* The AWS account doesn't have Claude Managed Agents in the region set by `aws_region`.
* The Amazon Bedrock project named by `workspace_id` doesn't exist. The provider doesn't check that the project exists when it is configured.

In both situations the resource remains in state, Terraform's record of what it manages. His next step is to inspect `aws_region` and `workspace_id` in the block he edited, then rerun the command.